Ravi is prototyping a machine-learning model that studies posture in dance rehearsals. His Windows app needs each frame of a dancer's video delivered to his own code.

The Zoom Video SDK's Raw Data Pipe delivers those frames, as the Zoom plugin's Windows Video SDK page shows. Calling `GetVideoPipe()` on the user returns an `IZoomVideoSDKRawDataPipe*`. He then calls `subscribe` with a resolution and a delegate, which is an object of his own class derived from `IZoomVideoSDKRawDataPipeDelegate`. In the plugin's example that class is `VideoRenderer`:

```cpp
IZoomVideoSDKRawDataPipe* pipe = user->GetVideoPipe();
VideoRenderer* renderer = new VideoRenderer();
pipe->subscribe(ZoomVideoSDKResolution_720P, renderer);

// To stop
pipe->unSubscribe(renderer);
```

Here `ZoomVideoSDKResolution_720P` requests 1280x720. Passing the same delegate to `unSubscribe` stops the frames.